**Q: I maintain our editorial guidelines and don't program. What would a review cycle look like, step by step, in an Agent Skill?**

Your guidelines file acts as the validator, meaning the standard that drafts are checked against. Claude does the checking by reading it and comparing, so no script is involved:

```markdown
## Content review process

1. Draft your content following the guidelines in STYLE_GUIDE.md
2. Review against the checklist:
   - Check terminology consistency
   - Verify examples follow the standard format
   - Confirm all required sections are present
3. If issues found:
   - Note each issue with specific section reference
   - Revise the content
   - Review the checklist again
4. Only proceed when all requirements are met
5. Finalize and save the document
```

Step 3 ties every problem to a particular section and ends by rerunning the checklist. Step 4 holds back saving until nothing is outstanding.